A reservation of rights letter, as laid out in Template ROR-01 of the sample Acme Insurance claims manual in Anthropic's claude-cookbooks repository, tells the insured that the insurer has identified a question about whether coverage applies. The insurer says it will continue to investigate and defend as appropriate. It also reserves the right to deny coverage, withdraw from defense or seek reimbursement if coverage is determined not to apply. The template, written for a made-up company, closes with the sentence "This letter is not a denial."